**Q: We build `tools` from a map, so order varies, and a few entries use `defer_loading`. Any risk to preserved thinking?**

Order is no risk. Preserved thinking is the Claude API check, on models like Claude Sonnet 5.5 and Claude Fable 5.2, that replayed `thinking` blocks match the conversation that produced them, and it treats tools as a set keyed by name. The same definitions in any sequence compare as equal.

The `defer_loading` entries have a conditional exemption. Such a tool is ignored as long as nothing has named it. Three things end that state: a tool result, a tool-search result, or a `tool_addition` that names the tool. From then on it is part of the comparison, so keep its definition unchanged in later requests.